To begin overlaying content on the user's camera video, a Zoom App enters the camera mode of the Zoom Apps SDK Layers API by opening a rendering context whose view is `'camera'`. The Zoom plugin in Anthropic's knowledge-work-plugins repository shows this step as a call to `runRenderingContext`:

```javascript
await zoomSdk.runRenderingContext({ view: 'camera' });
```

Leaving camera mode again takes one more awaited call, which has no arguments and is named `closeRenderingContext`:

```javascript
await zoomSdk.closeRenderingContext();
```